**Give me the overview, please. What's the sequence for putting self-hosted Claude Managed Agents sandboxes on `runc` in Kubernetes?**

Everything hinges on a Kubernetes RuntimeClass, which selects both the runtime and the nodes for sandbox pods. The setup for `runc`, the standard container runtime, has four steps:

1. Reserve the sandbox nodes with a label and a taint.
2. Create the RuntimeClass named `runc`.
3. Name that class in `cma-values.yaml`, the sandbox values file.
4. Install the sandbox chart, or update it if it's already installed.

This path is for clusters outside Google Kubernetes Engine (GKE) whose nodes can run neither gVisor nor Kata. Under `runc`, agents' commands share the node's kernel, so a kernel flaw can expose the node and all of its pods.